Helen runs the platform team at a regulated insurer. Her team has learned the hard way which deployment limits their environment imposes on Model Context Protocol (MCP) servers, and those lessons sit in an internal wiki. She doubts that protocol people would care about the view of an operator who does not write specifications.

Her experience is exactly what the MCP Financial Services Interest Group (FSIG) is looking for. FSIG is open to anyone, but it especially welcomes contributors from regulated institutions who can bring real-world deployment constraints and help drive proposals forward. Helen can join `#financial-services-ig` on the MCP Contributors Discord and describe the constraints her team meets. One boundary applies: competitively sensitive or non-public business information, such as pricing, costs, margins or customer lists, is out of scope under the MCP Antitrust Policy.